An auction house describes its lots overnight through the Claude Batch API, with every request sharing one cached system prompt. Reading the usage logs, the developer sees that some requests missed the prompt cache. She starts searching the prompt for whatever keeps changing and finds nothing.

Those misses need no repair. Misses among batch requests that are processed concurrently are not cache breakers. A real breaker is dynamic content sitting above the cache breakpoint, and its fix is to move that content into the user turn.

She also planned to add explicit breakpoints to the house's live bidder chat, where the logs show strong cache reads. That project can be dropped as well, because a Claude prompt cache that already reads well needs nothing further.